`build-connector` and `build-agent` are the two skills that extend Claude's Small Business plugin beyond what is already available. `build-connector` connects Claude to a tool that doesn't have an official connector yet, using the Claude connector directory and Zapier. `build-agent` turns a task you keep doing by hand into a skill, meaning a set of instructions for that task, which you can run by name or on a schedule.